**Q: Does a Claude Security plugin scan in Claude Code touch my files? I'm worried about committing or shipping a vulnerability report by accident.**

The only change a scan makes to your checkout is its results directory, `CLAUDE-SECURITY-<timestamp>/`. That directory carries its own `.gitignore`, so a stray `git add` doesn't sweep a report into a commit.

Shipping is a separate risk. Some packaging and deploy tools don't read that `.gitignore` file, so move report directories out while you package or deploy.

If you do want a report kept in history for an audit trail, delete that one `.gitignore` file inside the results directory and then commit the directory.